For up to 2 minutes, an app using Sign in with Claude (beta) can see a mix of ES256-signed and RS256-signed ID tokens. Apps able to accept both should do so, because a library that allows just one of them might turn away a sign-in in the meantime. This overlap follows a change of **ID token signing algorithm** to **RS256** in the Claude Console, while the switch is taking effect.